An engineering manager needs her team's wiki page rewritten and wants to watch the edits land. The volunteer group she runs on weekends needs something different: a new database of members' availability, started from nothing.

Claude's interactive connectors, which open a connected tool inside Claude, cover both jobs as Anthropic described them on November 10, 2026. With Atlassian's connector, a user opens a Confluence page beside the chat, asks Claude to write and edit, and reviews its changes live on the page. That suits the wiki rewrite if the page is in Confluence.

With Notion's connector, a user asks Claude to create a Notion doc or database. The manager can build the availability database as she chats, or edit it herself, without leaving Claude. Both tools are connected from Claude's directory.